**Decision Guide: Asking or Acting with the Waybill.ge Plugin**

Waybill.ge, a Claude marketplace plugin, links Claude to the financial systems that a company uses in Georgia and accepts requests in plain language. Some of its connections are described as read-only, meaning that a user asks questions about the data without changing it. The questions below help sort a request before it is typed.

**Is the request about the company's books?** Waybill.ge supports read-only questions about accounting kept in Balance.ge or in 1C (OneSoft). A question about the records fits. An edit to the records falls outside read-only access.

**Is it about deliveries or vehicles?** QuickShipper deliveries and GeoNav vehicles are covered on the same read-only terms as accounting.

**Is it about a bank account?** Three banks appear in the plugin's listing: Bank of Georgia, TBC Bank and ProCredit Bank. Access to accounts at all three is for read-only questions, so a request that would change an account does not match what the listing offers.

**Is it about a petroleum special invoice?** Here the plugin goes beyond questions. A user can view these invoices, and can confirm or reject those that the user has received.

Among the items in this guide, then, petroleum special invoices are the one case with an action attached, and that action applies to received invoices. Balance.ge, 1C (OneSoft), QuickShipper, GeoNav and the three banks are all question-only connections.